Technical writer Yolanda has just installed Claude Code with `winget install Anthropic.ClaudeCode` on Windows. She types `claude` in the same window, the shell says it can't find the command, and she is ready to uninstall and start over.

A new window should come before any reinstall. The terminal session she installed from keeps its old `PATH`, the list of folders the shell searches for commands. The same applies after `brew install --cask claude-code` on macOS.

She should open a new terminal window and run:

```bash
claude --version
```

A working Homebrew or WinGet install of Claude Code responds with a version number, for example:

```text
2.1.211 (Claude Code)
```

That output confirms the install. An install made with either package manager doesn't update itself by default, which differs from a native install.